**Allowing or blocking Claude's use of the browser in Claude Desktop**

Anyone who wants to decide whether Claude may use the browser built into Claude Desktop's Code tab should go to the app's settings. Open **Settings > Code** or **Settings > Claude Code** and look for the option called **Let Claude use the built-in browser**. It can be turned on or off from there.